**Getting readable advice with a Sonnet 5.5 executor**

*I want to log the advisor's text while running `claude-sonnet-5-5`. Opus 4.8 returns plaintext advice, so can I just use that as the advisor?*

No, and there is no plaintext alternative for this executor (the request's `model`). With the Claude API advisor tool (beta), `claude-sonnet-5-5` returns a 400 if the advisor is Claude Opus 4.8, 4.7 or 4.6, Claude Sonnet 5, or Sonnet 4.6.

The advisors it accepts in the tool's `model` field are `claude-mythos-5-2`, `claude-fable-5-2`, `claude-mythos-5-1`, `claude-fable-5-1`, `claude-mythos-5`, `claude-fable-5`, `claude-opus-5-6`, `claude-sonnet-5-6`, `claude-opus-5-5`, `claude-opus-5` and `claude-sonnet-5-5`. Each of them returns an `advisor_tool_result` block whose `content` is the encrypted `advisor_redacted_result`, which you can replay but not read.